# Worked Example: One User, Three Tool Access Choices in Claude

Claude's **Tool access** setting determines how connectors, the services connected to Claude, are loaded into a chat. Its modes are Auto (the default), Always available, and On demand. This example follows Priya as her collection grows.

**Stage one: six connectors, all used frequently.** Priya has fewer than 10 connectors and relies on every one of them, so Always available is the recommended mode. All six are loaded when a conversation begins, and Claude can use any of them immediately without extra steps. She accepts that this takes more conversation space upfront.

**Stage two: 20 tools, mixed usage.** Months later she uses some tools often and others only occasionally. A set of 10–30 tools with mixed usage points to Auto, so she uses Auto for her ordinary chats.

One task is different: it depends on a specific connector that has to work every time without fail. Always available is recommended for that case, so she selects it in the chat for that task. Because tool access is set per conversation, the selection applies only there and her other chats are not affected.

**Stage three: 35 tools.** At 30+ tools, the recommendation is On demand or Auto, and the same pair is recommended when multiple connectors are connected. Priya tries On demand in a new chat. If she prefers Auto after a few exchanges, she can switch in that same conversation, since the mode can be changed at any time.